**Troubleshooting: List Bundle Targets fails or looks incomplete (Claude Tag, beta)**

These entries cover `GET /v1/organizations/claude_tag/bundles/{bundle_id}/targets` on the Claude API, the call that lists the Slack channels and workspaces (Bundle Targets) a Claude Tag Bundle is attached to.

*The call returns HTTP 403.* The status alone does not identify the cause, because all four of this endpoint's specific error codes share it. Open the response body and read `error.details.error_code`. The endpoint-specific values are:

- `api_key_scope_missing`
- `claude_tag_writes_not_enabled`
- `compliance_configuration_restricted`
- `organization_level_scoped_api_key_required`

*The call fails with some other error.* Besides those four codes, the endpoint can return the Claude API's general HTTP errors, like any other method.

*An attachment I expected is absent.* Check who owns the Slack channel or workspace. Only those owned by the organization are listed. A Bundle attached to anything else has no Bundle Target for that attachment, so no amount of paging will reveal it.

*The list stops after 20 entries.* Twenty is the default page size, so more targets may remain. Look at `next_page` in the response. When it holds a string, send that string back as the `page` query parameter to fetch the following page. The cursor is opaque, so pass it along unchanged. A null `next_page` means you have reached the last page and nothing further is available.